Once an MCP server is running over Streamable HTTP on your computer, Claude Code on the same machine can connect to its localhost URL. The server occupies the terminal that started it, so open another one. Pick any name you like; `rooms-http`, for example, keeps this version distinct from a stdio version called `rooms`. Then register the URL, passing `--transport http` so that Claude Code knows the transport is Streamable HTTP:

```bash
claude mcp add --transport http rooms-http \
  http://localhost:8000/mcp
```